**Questions and answers: writing `search_result` blocks with the Anthropic Go SDK**

*What Go value represents a search result in a Claude API request?*
It is an `anthropic.ContentBlockParamUnion` with its `OfSearchResult` field pointing at an `anthropic.SearchResultBlockParam`. The outer struct is a union, a wrapper that stands for a content block of some kind, and the inner struct holds text that the application retrieved for Claude to use.

*Which fields does the inner struct take?*
A cited search result fills in four. `Source` and `Title` are strings, for instance `"https://docs.example.com/auth"` and `"Authentication"`. `Content` is the retrieved text, and `Citations` is the citation config.

*Can the retrieved passage be assigned to `Content` as a string?*
No. Unlike `Source` and `Title`, this field is a slice of `anthropic.TextBlockParam` values, and the passage goes in an element's `Text`. A single sentence still needs the slice form, with its double braces.

*Does the user's question need a separate message?*
It does not. `anthropic.NewUserMessage` takes the search result and the question as consecutive blocks:

```go
anthropic.NewUserMessage(
    anthropic.ContentBlockParamUnion{OfSearchResult: &anthropic.SearchResultBlockParam{
        Source:    "https://docs.example.com/auth",
        Title:     "Authentication",
        Content:   []anthropic.TextBlockParam{{Text: "Send the API key in the Authorization header."}},
        Citations: anthropic.CitationsConfigParam{Enabled: anthropic.Bool(true)},
    }},
    anthropic.NewTextBlock("How do I authenticate?"),
)
```

The first block supplies a passage about authentication with citations enabled, and the second asks the question that the passage answers.

*Is a user message the only place for these blocks?*
A tool result is the other permitted location. A `search_result` block can sit directly in a user message, as in the code above, or inside the result that the application returns for a tool.